**A colleague told me Safety Case and Transcript storage is always optional in Enterprise Frontier Safeguards. We run Claude Platform on AWS. Can we skip it?**

Your colleague's claim holds only for Claude Platform, where the setting is optional. On Claude Platform on AWS, Enterprise Frontier Safeguards (EFS, in beta) requires it, so you can't skip it. EFS also requires it on Claude Models on Google Cloud (Anthropic managed).

The **Safety Case and Transcript storage** setting controls where Anthropic sends Safety Cases and Transcripts, the readable copies of your prompts and responses. On your platform, both go to a bucket in your own cloud account.